**Running a listener on the clock instead of on mail activity**

Some jobs in the email-agent demo (repository `anthropics/claude-agent-sdk-demos`) depend on the time of day, such as a morning summary. No message causes such a run, so the TypeScript handler is passed an object holding a `timestamp` of type `Date` and an optional `cron` string where mail events would pass an `Email`. The `ListenerContext`, the object that offers notifications and email actions, still arrives as the second parameter. The cron-based event that works this way is `scheduled_time`.

```typescript
export async function handler(data: { timestamp: Date, cron?: string }, context: ListenerContext): Promise<void> {
  await context.notify(`Good morning! Daily summary for ${data.timestamp.toDateString()}`);
}
```